A few rows without a chat and session tag value are normal, but a whole report without one calls for three checks. First, is the tag allowed on chats and sessions? Second, does the request to the beta Usage and Cost Analytics API on Claude Platform include `tags.claude_apps[<key>]` in its grouping? Third, does the parsing code look under `claude_apps` using the tag key spelled exactly as it's stored?